**Preflight checklist: before you open the limit increase form on Claude Platform on AWS**

The Claude Console has a form for asking Anthropic for higher rate limits or a higher usage tier. An organization may submit it only once every 24 hours, so confirm these points first.

- [ ] **Right organization.** The Console can't switch between Claude Platform on AWS organizations. If you are in the wrong one, sign out and reauthenticate from the AWS Console with the IAM role for the intended organization's AWS account.
- [ ] **Eligible organization.** HIPAA readiness, a Zero Data Retention (ZDR) arrangement, or customer-managed encryption keys (CMEK) rule the form out, even when IAM permissions are complete. You would see **Contact sales** or an error on sending. Give the same details to your Anthropic account representative or Anthropic support (support.claude.com), a route open to all other organizations too.
- [ ] **Admin role.** Sign in as Admin and open `platform.claude.com/spending/rate-limits`. **Request higher limits** sits at the top right.
- [ ] **Two IAM actions.** The feature passes through the AWS gateway, so your principal also needs `aws-external-anthropic:ListAccountRateLimitIncreaseRequests` to see the button and `aws-external-anthropic:CreateAccountRateLimitIncreaseRequest` to submit. Both are account-scoped and require `"Resource": "*"`. Lacking the first, you silently get **Contact sales**. Lacking the second, submission returns an error.
- [ ] **An answer for each field.** None is optional, although numbers can be rough:
  - **Which models?**
  - **Peak tokens per minute**
  - **What are you building, and why do you need higher limits?** (state a tier or spend cap request here)
  - **Expected monthly spend**, as a whole number of US dollars
  - **Contact email**, a single address

After you click **Send request**, Anthropic support reviews the submission and writes back to that address.